Every failed check on the screen can trace back to a single AWS organization policy that refuses Anthropic, and editing the setup files isn't needed if so. Investigate this after confirming that your AWS setup and the Claude Console dialog's command were both right. If reviewing the command reveals that you altered the bucket name, tell your Anthropic account team. These steps apply to Enterprise Frontier Safeguards (beta) buckets on Amazon S3 whose first failed **Test setup** check begins "Anthropic could not assume the verify role".